Knowing which listed certificate authority (CA) each install depends on is what keeps a revocation from breaking a Claude Enterprise MCP tunnel. Requests fail immediately wherever the revoked CA is still in use, so the mapping has to exist beforehand, for all installs. You build it by printing the CA fingerprint install by install and finding the matching CA under **Certificates** on the tunnel's page. For releases earlier than 3.0.0, ask your Anthropic account team for the fingerprint.